**Should my validator reject any project ID that lacks the `claude_proj_` prefix?**

*Every project tag example I've read uses that prefix, so I hard-coded it.*

Loosen the check, because claude.ai has two kinds of project and both can carry project tags, the labels that Claude Enterprise uses to classify usage and cost.

- **Classic project:** bundles chats, and its ID starts with `claude_proj_`.
- **Project in the new projects experience:** one ongoing conversation in which Claude coordinates related work, and its ID starts with `chan_`.

The beta Admin API endpoints for project tags work with either kind. A `chan_` ID goes in the same position as the `claude_proj_` ID in this Python SDK call:

```python
client = anthropic.Anthropic()

project_tags = client.beta.organization.apps.projects.tags.retrieve(
    "claude_proj_01KGp4eZNug9ri4kE35RSppq"
)
```